The Nansen plugin for Claude has 13 data tools, all read-only and all using Nansen API credits. They are `address_counterparties`, `address_portfolio`, `address_related_addresses`, `general_search`, `smart_traders_and_funds_token_balances`, `token_current_top_holders`, `token_discovery_screener`, `token_info`, `token_ohlcv`, `token_quant_scores`, `token_recent_flows_summary`, `token_who_bought_sold` and `wallet_pnl_summary`. The plugin's marketplace listing also shows three separate feedback tools, which are free and are not part of this group.